**Read the Bundle back when its events look wrong**

Three symptoms point to one cause: a plugin change with no event, a repository event that lists no changes, and a credential or domain entry event for something that was never stored. Each can follow a Bundle change in the Claude Tag API (beta, Claude Enterprise only) that returned `503`. In that case the Activity Feed can't settle what happened, so check the Claude Tag Bundle itself by reading its plugin list, repository lists, credential list or domain entries.